Working out an app's overall design comes after reading its spec in Anthropic's "How We Claude Code" workshop sample. The spec is the product of phase 1, and two different names for that phase's folder appear: the workshop README calls it `phase-1-exploration`, while the prompt that asks for the spec points to `../phase-1-planning`. That prompt, which has the AI read the spec file and then help the user with the design, is the phase 2 file `how-we-claude-code/phase-2-planning/PROMPT.MD` in the cwc-workshops GitHub repository.